**Which policy stopped a registered marketplace from loading?**

When Claude Code declines to load plugins from a marketplace you have registered, the error in the **Errors** tab of `/plugin` comes with a guidance line that reveals the type of managed setting involved. A list of allowed sources, or the text `Contact your administrator to configure allowed marketplace sources`, indicates the allowlist, `strictKnownMarketplaces`. The text `This marketplace source is explicitly blocked by your administrator` indicates the blocklist, `blockedMarketplaces`.